# Decision Guide: Which Workspaces Should a Federation Rule Cover?

The `anthropic_federation_rule` resource of the Anthropic Terraform provider (public beta) binds an external OIDC identity to Anthropic. Every OAuth access token it mints is valid for a single workspace where the rule is enabled. When several workspaces qualify, the choice belongs to the caller and is made at exchange time. The configuration decides which workspaces qualify.

**One workspace.** Set `workspace_id`, which is required unless `applies_to_all_workspaces` is `true`. Pointing it at a different workspace later disables the rule in the old one. Deleting the argument leaves the rule's workspaces as they are.

**A chosen set of workspaces.** Add further workspaces with the separate `anthropic_federation_rule_workspace` resource. The read-only `workspace_ids` attribute lists the workspaces that the rule is enabled for.

**The whole organization.** Set `applies_to_all_workspaces = true`. The rule is then enabled for every workspace, including ones created later. Token exchange ignores `workspace_ids` in this mode, although the list may still hold entries.

**Check membership before deciding.** The target is the service account that minted tokens act as. For a rule enabled through `workspace_ids` or `applies_to_all_workspaces`, that service account must be a member of the workspace the token is scoped to. It is implicitly a member of the default workspace. An organization-wide rule therefore still depends on the service account belonging to whichever workspace the caller picks.

**Older rules differ.** A rule that carries only the legacy `workspace_id` binding does not enforce the membership check, and its `workspace_ids` list may be empty.